**How to change the cost basis strategy in TRES Finance**

The tres-cost-basis skill in the TRES Finance plugin for Claude Code gives Claude a procedure for changing an organization's cost basis strategy, the method used to cost asset lots. The strategy consists of a default plus optional periods, which are overrides for date ranges.

1. **Read the existing periods.** Before updating a period-based configuration, Claude runs the GraphQL query `getCostBasisStrategyByDate`, whose `response` contains `defaultStrategy` and the `strategyPeriods` list. This matters because the update mutation replaces ALL periods, so skipping the read risks overwriting them by accident.

2. **Confirm with the user.** Claude must always get confirmation before executing, since a new strategy affects all future cost basis calculations and requires a recalculation.

3. **Send the mutation.** It returns `success` and `message`.

```graphql
mutation UpdateCostBasisStrategyByDate(
  $defaultStrategy: CostBasisStrategy!,
  $strategyPeriods: [CBStrategyPeriodInput]!
) {
  updateCostBasisStrategyByDate(
    defaultStrategy: $defaultStrategy,
    strategyPeriods: $strategyPeriods
  ) {
    success
    message
  }
}
```

The `CostBasisStrategy` enum accepts `FIFO`, `FIFO_IMPAIRMENT`, `LIFO`, `AVG`, `MAX_GAINS` or `MAX_LOSSES`. Each period supplies a `startDate`, an `endDate` and a `strategy`. These variables set FIFO as the default and LIFO for 2024:

```json
{
  "defaultStrategy": "FIFO",
  "strategyPeriods": [
    {
      "startDate": "2024-01-01T00:00:00Z",
      "endDate": "2024-12-31T23:59:59Z",
      "strategy": "LIFO"
    }
  ]
}
```

4. **Offer a recalculation.** Once the change succeeds, Claude asks whether the user wants to trigger a cost basis recalculation.